Before a finished Claude Managed Agents session is archived or deleted, its stored status has to catch up with the idle event, or the call can return a 400. The safe order is to wait until `status !== 'running'` and only then call `client.beta.sessions.archive(session.id)` or delete. Ten checks spaced 200 ms apart are an example, giving roughly 2 seconds; past that, skip the archive and either let the session settle or escalate. An open workflow run needs handling beyond the status. In the TypeScript SDK, each check is this call:

```ts
const s = await client.beta.sessions.retrieve(session.id)
```